A volunteer who runs the website of a community choir has an online rehearsal page half finished. The page already hears when a singer turns a camera on or off, but he does not know what to do next to show or remove that singer's picture.

The Zoom plugin's framework-integrations guide (the plugin is partner-built and lives in Anthropic's knowledge-work-plugins repository) shows the handler for the Zoom Video SDK's `peer-video-state-change` event:

```typescript
client.on('peer-video-state-change', async ({ action, userId }) => {
  if (action === 'Start') {
    const el = await stream.attachVideo(userId, VideoQuality.Video_360P);
    container.appendChild(el);
  } else {
    await stream.detachVideo(userId);
  }
});
```

When `action` is `'Start'`, `attachVideo` returns an element for that user's video, and the app adds it to the page with `container.appendChild(el)`. For any other action, the app calls `detachVideo(userId)`. Here `stream` comes from `client.getMediaStream()`, which he must call only after `join()`.